For an operations review, a support-tools developer wants hour-by-hour Claude API usage over three days, delivered so that each chunk covers exactly one day and can fill one dashboard panel.

The `limit` parameter of the `usage_report/messages` endpoint in Anthropic's Admin API controls this. It sets how many time buckets (the report's time slices) come back per page. With hourly buckets, a limit of 24 makes each page one day:

```python
params = {
    "starting_at": "2025-06-01T00:00:00Z",
    "ending_at": "2025-06-04T00:00:00Z",
    "bucket_width": "1h",
    "group_by[]": ["model"],
    "limit": 24,
}
```

A 3-day range like this one arrives as 3 pages of 24 buckets, 72 in total. To reach pages two and three, the developer passes each response's `next_page` value as the `page` parameter while `has_more` is true. Hourly requests allow at most 168 buckets each, and the call requires an Admin API key (`sk-ant-admin...`) from the Claude Console.